After every call to Claude, a Ruby flashcard app for physics students parses the reply text, loops over the resulting hashes and builds an object for each card. The developer would like to delete that glue code.

The Claude Ruby SDK does this work when the request uses structured outputs, the feature that holds a response to a schema. Pass an `Anthropic::BaseModel` subclass as the output format, then read `message.parsed_output`. It holds an instance of that class, and nested models are instantiated as well.

```ruby
class FamousNumber < Anthropic::BaseModel
  required :value, Float
  optional :reason, String
end

class Output < Anthropic::BaseModel
  required :numbers, Anthropic::ArrayOf[FamousNumber]
end

message = client.messages.create(
  model: Anthropic::Model::CLAUDE_OPUS_5_6,
  max_tokens: 1024,
  messages: [{ role: "user", content: "give me some famous numbers" }],
  output_config: { format: Output }
)

message.parsed_output
# => #<Output numbers=[#<FamousNumber value=3.14159... reason="Pi is...">...]>
```

The outer value is an `Output`, and each element of `numbers` is a `FamousNumber` object rather than a hash.